**Right now my Claude API agent sends notifications by running curl through bash. I want a human to approve each one first. Easy fix?**

It becomes easy once sending is its own tool. Today your harness, the code that executes Claude's tool calls, receives something like this:

```
bash -c "curl -X POST ..."
```

That is only a command string, shaped like every other bash call, so it's hard to gate. The harness gets no action-specific signal that a message is about to leave.

Define a dedicated `send_email` tool instead. A call to it identifies the action and carries typed arguments, so the harness can hold the call, ask the user to confirm, and run it only after approval. Sent messages are hard to reverse, which makes them natural candidates for this treatment.